**Missing, wrong, or changed user profile ID: what does the Claude API do in each case?**

A user profile ID is the `uprof_` value that ties a request to one end customer, and the three cases behave differently.

With no ID, the request simply isn't attributed to any end customer. A malformed or unrecognized ID gets the request rejected with a `400`.

A change matters when a `passthrough` profile is involved, the type for companies that buy API access from you. Switching to or from a `passthrough` ID in the middle of a conversation can cost that conversation its earlier thinking blocks. Send the same `passthrough` ID on every request in a conversation.